**How to Prepare the Claude Marketing Plugin for Brand-Consistent Work**

These steps cover adding the Marketing plugin for Claude, giving it your brand rules, linking other tools and checking a draft.

1. **Add the plugin.** Its page in the Claude plugin marketplace at claude.com carries an "Add to Claude" link. The plugin comes with eight skills: brand-review, campaign-plan, competitive-brief, content-creation, draft-content, email-sequence, performance-report and seo-audit.

2. **Record your brand rules.** Put your brand voice and style guide into local settings. This configuration is what provides automatic enforcement of brand standards.

3. **Connect your tools.** The plugin can connect to other tools via MCP, the connection method its listing names. The examples given are Slack, Canva, Figma, HubSpot, Amplitude, Ahrefs and Klaviyo, and the stated benefit is a richer workflow.

4. **Review a draft before it ships.** Run the review command:

```
/brand-review
```

The command compares content with three references: your brand voice, your style guide and your messaging pillars. Where the content departs from them, the review flags the deviation by severity.

5. **Work through the fixes.** The flagged deviations come with specific before/after fixes. The severity ratings give you one way to order the edits, and the before/after pairs show which wording to change.